**We're reviewing what Calendly exposes in Claude before we roll it out to the team. What tools are there for meetings and the people invited to them?**

Calendly's Claude marketplace listing includes these six meeting and invitee tools:

```
meetings-list_events
meetings-get_event
meetings-cancel_event
meetings-create_invitee
meetings-list_event_invitees
meetings-get_event_invitee
```

The first three are named for events, with list, get and cancel actions. The other three are named for invitees, with create, list and get actions. For a review, note that `meetings-cancel_event` and `meetings-create_invitee` have names describing changes, whereas the remaining four describe listing or retrieving. The `meetings-` prefix also appears on three separate tools for invitee no-shows.